**I hop between a dozen repos a week, and I'm tired of re-adding the same MCP server in each one. It's just for me, not my team. Is there a set-it-once option?**

Yes: user scope. In Claude Code, a Model Context Protocol (MCP) server added with `--scope user` is active in every project you open and stays private to you. Here it is with the hosted Claude Code documentation server:

```bash
claude mcp add --scope user --transport http claude-code-docs https://code.claude.com/docs/mcp
```

The definition goes in `~/.claude.json` under the top-level `mcpServers` key. Without the flag, Claude Code uses `local` scope, which covers only the current project. If you already have a local entry for the server, remove it first with `claude mcp remove claude-code-docs --scope local` so there is a single definition.